**Q: When ChatPlace's Virale tells a creator about their audience, it's just filling in a stock persona template, isn't it?**

It isn't, according to Anthropic's case study on ChatPlace. Virale, the company's AI content agent for Instagram creators, has a memory that accumulates real data over time from audience conversations, automation interactions and content performance. A creator can ask "research my audience, what are their main pain points?" and receive a structured breakdown by audience segment, derived from actual subscriber interactions rather than templates. The case study adds that the intelligence becomes more precise the longer the account stays connected.